# Troubleshooting: `/rewind` reports "No files were restored" in Claude Code

**Symptom.** You use `/rewind` in Claude Code to restore code to an earlier checkpoint, and you get this error:

```text
Failed to restore the code:
No files were restored: 1 file failed (backup missing, or the file could not be updated)
```

**Meaning.** The restore failed on at least one file and put back no files at all. The text in parentheses gives the two possible causes: the saved copy of the file is gone, or something blocked the change on disk.

**Cause 1: the backups aged out.** Claude Code's retention sweep deletes a session's backups, by default about 30 days after the session last saved one. The checkpoint list outlives the backups, so a session resumed after that point still shows checkpoints in `/rewind`, and choosing one can fail.

**Cause 2: the session is a fork with an incomplete copy.** Forking, for example with `--fork-session` or `/branch`, copies the original session's backups into the new session. Any backup that couldn't be copied, for instance because the disk was full, is absent from the fork. A checkpoint that depends on it can fail to restore.

**Cause 3: the write was blocked.** After you chose **Restore code**, Claude Code couldn't write or delete a file.

**Fixes**

- For causes 1 and 2, retrying doesn't help, because `/rewind` fails the same way once the backups are gone. Ask Claude to reverse its edits, or restore the files from version control.
- For cause 3, remove the obstacle, such as file permissions, and run `/rewind` again.
- To keep backups longer in future sessions, raise the `cleanupPeriodDays` setting.

If the message also says `N paths were skipped for link safety`, treat those paths as you would for the warning `Restored the code, but skipped N files`.